Two 2×2 matrices with identical support can have different ranks: rank 1 for [[1,1],[1,1]] and rank 2 for [[1,1],[1,−1]]. That pair refutes the general claim "rank depends only on monomial support". In the proof where the claim appeared, the specific conclusion was nonetheless true, and its actual justification was the factorization sgn(π) = f(S)·g(T). The math-olympiad plugin (anthropics/claude-plugins-official) gives this case in verifier_patterns.md as its illustration of Pattern 40, "One-line-proof-too-clean".